**Code review: a Python settings module for a Claude Sonnet 5 service**

The pull request adds this file for a service that calls the Claude API:

```python
MODEL = "claude-sonnet-5"
INPUT_USD_PER_MTOK = 2.00
OUTPUT_USD_PER_MTOK = 10.00
CACHE_READ_SHARE = 0.10   # applies to every Claude model
SHUTDOWN_DATE = "2027-06-30"
```

**`MODEL`.** The value is correct for the Claude API. The description mentions a later Amazon Bedrock deployment, where the ID is `anthropic.claude-sonnet-5`, so make this setting configurable. Please also add a link to "Model IDs and versioning" (https://platform.claude.com/docs/en/about-claude/models/model-ids-and-versions), which explains the workings of model IDs, aliases and pinned snapshots for whoever edits this line next.

**Price constants.** MTok means one million tokens, and $2 input with $10 output matches Claude Sonnet 5. The comment on `CACHE_READ_SHARE` is wrong. A prompt caching read costs 10% of the base input price on Claude Sonnet 5, which is $0.20 / MTok, but the share differs by model: it is 5% on Claude Sonnet 5.6 and 2.5% on Claude Fable 5.2. The file also omits cache writes and the 50% Batch API discount. Cite the Pricing page, https://platform.claude.com/docs/en/about-claude/pricing, where Claude Platform keeps the complete price list with batch discounts and prompt caching rates.

**`SHUTDOWN_DATE`.** This name overstates the commitment. Claude Sonnet 5 has the status Active (legacy), and its retirement is not sooner than June 30, 2027, which is an earliest date and not a scheduled shutdown. Rename it to `EARLIEST_RETIREMENT`. Reference "Model deprecations" at https://platform.claude.com/docs/en/about-claude/model-deprecations, since that page tracks lifecycle status and retirement commitments across all Claude models.

Requesting changes on the cache comment and the date name.